**Personal notes come last at each directory level**

To have Claude read your own notes after a directory's main instructions, you don't need to arrange anything by hand. Claude Code orders the two instruction files in a directory so that the main file, `CLAUDE.md`, enters context first and the personal one follows it. For example, in `shop/api/`, the content of `shop/api/CLAUDE.md` precedes your notes. The file that takes this final position at its level is `CLAUDE.local.md`.